**The ✅ reaction for closed Claude Tag threads**

A ✅ reaction is the convention for marking a Claude Tag thread in Slack as closed. Add it to anything you consider done. The second half of the habit is to tell your digest routine, the standing work you set up in a channel to post summaries, to skip threads that carry the reaction.